**Q: We ship an app that embeds Claude Code. Can the app itself enable `allowManagedModsOnly`, or is that only for admins?**

Your app can enable it. Claude Code 2.1.328 (November 19, 2026) added support for apps that embed Claude Code to switch on `allowManagedModsOnly`, which is an option of the policy plugin.

The app does not get the final say, though. An admin's managed settings still win, so where those settings and your app's choice differ, the managed settings decide the result. Build your app on the assumption that switching the option on is subject to the admin's configuration, and check that the embedded Claude Code is 2.1.328 or later.